A new homeowner types, "the bendy thing that goes under the sink and keeps smells from coming up." The hardware store's catalog lists the part under its trade name, and an engineer on the store's app team is deciding what the assistant should send to the search.

Anthropic's `anthropics/commerce-agents` repository covers this in the shopping agent's `search-discovery` skill, which turns a described need into a shortlist and a pick. Its instruction reads: "Word the query in the catalog's vocabulary and leave the customer's phrasing behind." The agent is told to phrase its search in the terms the catalog uses for products, not to pass along the customer's sentence. For the homeowner, the query would use the catalog's name for the plumbing part, and the words "bendy thing" would stay out of it.